**Capping each attempt at five seconds with Guzzle**

A five-second cap on an attempt has to live in the HTTP client when calling Claude from PHP. Create a `GuzzleHttp\Client` with `'timeout' => 5.0` (the unit is seconds) and hand it to the Claude API PHP SDK under the `'transporter'` option.

```php
use Anthropic\Client;
use GuzzleHttp\Client as GuzzleClient;

$http = new GuzzleClient(['timeout' => 5.0]);
$client = new Client(requestOptions: ['transporter' => $http]);
```

Placing `'timeout'` directly in `requestOptions:` and stopping there would leave the request unlimited by that setting, because the SDK doesn't enforce it.